`zoom-meeting-sdk-android`, the Android Meeting SDK skill in the partner-built Zoom plugin for Claude (GitHub repository `anthropics/knowledge-work-plugins`), is marked `user-invocable: false` in the front matter of its `SKILL.md`. The same front matter gives six trigger phrases, which cover the SDK by name, the default and custom UI, and joining or starting a meeting:

```yaml
user-invocable: false
triggers:
  - "meeting sdk android"
  - "zoom android sdk"
  - "android default ui"
  - "android custom ui"
  - "join meeting android"
  - "start meeting android"
```